After years at an advice-only firm registered with the SEC, an advisor moves to a firm that is both an adviser and a broker-dealer. She wants to know whether more rules now apply to her seminar invitations. The SEC compliance checklist in Anthropic's Claude for Financial Advisors plugin, a snapshot as of July 2026, says they do. Her old firm, an SEC-registered RIA (registered investment adviser), falls under Rule 206(4)-1 and Section 206. Rule 206(4)-1 is the Marketing Rule, which binds advisers registered or required to be registered with the SEC, and Section 206 carries the antifraud duties. Her new firm is a dual registrant, meaning RIA plus broker-dealer. It is governed by both of those and also by FINRA 2210 and Reg BI, the two rules the checklist assigns to broker-dealers.